Three permissions, namely writing new docs, posting in company channels and accessing production logs, define a single-purpose system account agent at Anthropic. With them it responds to alerts by reading logs, finding a bug's root cause, drafting the post-mortem and sometimes writing the code fix. Deployment is off limits: to contain the blast radius, a separate system of agent and human reviewers must supply the fix. This is Anthropic's Claude-based incident response agent, as Deputy CISO Jason Clinton described it on July 21, 2026.